**Getting cache-read billing on a client-side retry from Claude Fable 5**

An application that retries blocked Claude Fable 5 requests itself, without the API's server-side fallback feature, can still have its fallback model request billed as a cache read. What it needs is delivered in the refusal: the classifier block's `stop_details` object carries an extra value for this purpose. The associated beta is named `fallback-credit-2026-06-01` in the Claude Cookbook guide on fallback, and the value itself is the `fallback_credit_token`.